The severity norms in the example ONCALL.md of Anthropic's oncall-kit, a fictional policy for a web shop's checkout on-call, have three levels. A page, at any hour, is for checkout being down or degraded for real users now, meaning any row of the paging table. A business-hours ping covers a single-processor oddity with failover healthy, or elevated-but-under-threshold trends. A morning log line covers everything else.